When a caller builds a request, code in the `ant` CLI is not supposed to validate, reorder, default or drop any part of it, and a reviewer who finds such code reports it as Important. Repeating on the client a validation that the API already does earns the same label. So does failing on something this version of the code doesn't know, whether an enum member, a union variant or a field. All three rules appear in REVIEW.md, the review instructions of anthropics/anthropic-cli.